**Workflow recording in Claude in Chrome: where it is available**

Workflow recording is a feature of Claude in Chrome, the browser extension that lets Claude read, click, and navigate websites. It exists only in the classic side panel, the older panel experience that some Enterprise organizations still have. A person whose side panel already runs as a Claude Cowork session has no way to switch back to the classic version. On Pro, Max, Ultra, and Team plans, the alternative is to record a skill in Claude for Mac.